A graduate student wants to contribute to the Model Context Protocol (MCP). Her interest is transport, but her idea isn't among the bullet points on the project's plan, and she doesn't know whom to ask. The MCP roadmap, updated 2026-11-16, answers both points.

Each priority area names the Core Maintainers responsible for it, and anyone interested in contributing can reach them on Discord. For HTTP-Native Transport Unification and Hardening, they are Kurtis Van Gent and Nick Cooper. The items listed under an area, here HTTP over stdio and caching, are the deliverables prioritized for the roadmap period. They are not the whole area: the remainder is open scope, where Working Groups are expected to define and contribute further work. An unlisted transport idea can still fit, so she can raise it with those maintainers on Discord.